**I'm just getting started with Claude Managed Agents. What are the main building blocks I need to understand?**

There are four. An Agent, at `/v1/agents`, is the saved and versioned definition of what the agent is and can do. A Session, at `/v1/sessions`, is one stateful interaction with that agent, and it produces a stream of events. An Environment, at `/v1/environments`, is a template describing how containers get provisioned. The Container is the isolated compute instance where the agent's tools execute.

Only the first three have API endpoints. The Container has no endpoint of its own: it is provisioned from the Environment template, and the agent loop on Anthropic's orchestration layer acts on it through tool calls.